**Did the blocked attempt change anything?**

Nothing on the attestation changes, and searching the Activity Feed for the attempt turns up no record. That is the expected result in claude.ai when the Security posture page turns down a save because a comment is hidden or failed to load. Since such a refused save is never recorded as an activity, the feed cannot be used to confirm that a member tried.